**The RRF formula**

The Reciprocal Rank Fusion (RRF) formula computes one combined score for a document that has been ranked by several search methods:

```
RRF_score(d) = Σ(1 / (k + rank_i(d)))
```

Here `rank_i(d)` is the rank of document `d` in the i-th search result, and `k` is a constant, typically 60. A higher score means a more relevant text chunk. The Claude Academy course on Claude with Google Cloud's Vertex AI applies this formula in its multi-index RAG (retrieval-augmented generation) pipeline to merge vector search results with BM25 results.